**Which Claude mobile apps an organization allows**

The single admin setting "Mobile app restriction" surfaces as two values when read through the Claude Compliance API with `GET /v1/compliance/organizations/{organization_id}/settings`. Permission to use Claude for Intune is one of them, and it records only permission: the app may still not be set up when the value is true. That entry is `managed_mobile_apps_enabled`. Permission for apps like Claude for iOS and Claude for Android, which says nothing about Claude for Intune, is the other, named `public_mobile_apps_enabled`.